# Code review: an `env` block in a Claude Code project settings file

A pull request adds this `.claude/settings.json` to a repository:

```json
{
  "env": {
    "API_TIMEOUT_MS": "1200000",
    "BASH_DEFAULT_TIMEOUT_MS": "300000",
    "CLAUDE_CONFIG_DIR": "~/.claude-work"
  }
}
```

**Structure: approved.** Claude Code takes environment variables from the `env` key of a `settings.json` file, and creating the file when none exists is the right move. The two timeout entries are written correctly.

**`CLAUDE_CONFIG_DIR`, first problem: the tilde.** Values in `env` are copied into Claude Code's environment exactly as typed. A shell never sees them, so `~` remains a literal tilde, and `$HOME` would fare no better. A variable that takes a path needs the absolute path:

```json
"CLAUDE_CONFIG_DIR": "/home/you/.claude-work"
```

**`CLAUDE_CONFIG_DIR`, second problem: the file.** Correcting the path won't make the entry work here. Project and local settings can't set some variables, and `CLAUDE_CONFIG_DIR` is one of them. The OpenTelemetry exporter variables are in the same group, although certain OpenTelemetry off values still apply from these files. Delete the line. Moving it to `.claude/settings.local.json` doesn't help, since local settings have the same restriction.

**Question for the author.** Are the timeouts a team decision or a personal preference? If they are personal, `.claude/settings.local.json` limits them to you in this project. Should you create that file by hand, add it to your gitignore. It is gitignored for you when Claude Code itself saves a setting to it.

**Note for whoever merges.** `env` values in different settings files follow settings precedence. If an admin's managed settings define `API_TIMEOUT_MS`, that entry overrides the one in this file and any in user settings.